Other browser extensions can get in the way when Claude interacts with a webpage, so turning off the ones that might interfere is one remedy when Claude's browser actions go wrong. Running the newest Chrome release is another, and reloading the page and beginning the task again is a third. These are the fixes to try when actions in the Claude in Chrome extension aren't working as they should.